**Q: We send new beehiiv subscribers a welcome series, and I have a feeling people stop reading partway through, but I can't tell where. Can Claude help me work that out?**

A: The Beehiiv plugin in the Claude plugin marketplace includes `automation-dropoff` for this kind of question. It looks at a beehiiv automation, and a welcome series is the example that the listing gives. According to the listing, it does two things: it finds where subscribers disengage or leave, and it explains why. It is meant for cases where someone asks how their welcome sequence is performing, and it applies to other beehiiv automations as well as welcome sequences.